An application that alerts only on session events will miss two kinds of memory store trouble in self-hosted Claude Managed Agents (beta) environments. One is a store that can't be mounted, and the other is a failed background sync between the local directory and the store. Neither reaches the session. The SDK `EnvironmentWorker` in Python, TypeScript or Go writes both to its log instead, which makes the worker log the place to investigate them.